`arecord` (from ALSA utils) and `rec` (from SoX) are the fallback audio recorders for Claude Code voice dictation on Linux. Normally Claude Code records with a built-in native module, which it uses on macOS, Linux, and Windows. The fallback applies on Linux when that native module cannot load. If neither `arecord` nor `rec` is available, the `/voice` command prints an install command for your package manager.